**I just want something to paste in a terminal. How would I curl the list of Slack channels and workspaces a Claude Tag Bundle is attached to, and where does my API key go?**

Set `BUNDLE_ID` to the Bundle's identifier (it starts with `capp_`) and `ANTHROPIC_API_KEY` to your key, then call the Claude API's beta List Bundle Targets endpoint:

```bash
curl https://api.anthropic.com/v1/organizations/claude_tag/bundles/$BUNDLE_ID/targets \
    -H 'anthropic-version: 2026-10-21' \
    -H 'anthropic-beta: experimental-claude-tag-2026-10-21' \
    -H "Authorization: Bearer $ANTHROPIC_API_KEY"
```

The key travels as a Bearer token in the `Authorization` header. Keep the double quotes on that line so the shell expands the variable. The reply holds the first page of the Bundle's targets, limited to channels and workspaces your organization owns.